**Q: What's the `37/50 cases` badge next to my newest variant in `report.html`? The score looks great and I'd like to send it round.**

Hold off on sending it. That badge is how the full `/claude-api hillclimb` viewer (`build-report.mjs`) marks a partial `N/M cases` run: the report was built while the eval runner was still appending results, and the variant's score covers only the 37 cases that had landed. A partial read can even show a sign that flips when the batch finishes. Wait for the runner to exit, rebuild, and share that version.

The lite builder (`build-report-lite.mjs`) gives a weaker signal in the same situation. It shows only a lower case count for the unfinished variant. A mid-run report from either builder should not be published.